`display`, when left out of the Claude API `thinking` parameter, falls back to a value that depends on the model.

| Models | Default `display` | Block's `thinking` field |
| --- | --- | --- |
| Claude 4.6 and earlier | `"summarized"` | Holds a summary |
| Claude 4.7 and later, and Claude Mythos Preview | `"omitted"` | Empty |

A request to a model in the second row, such as Claude Opus 4.8 (`claude-opus-4-8`), must set `display: "summarized"` explicitly to get a thinking summary back.